**Q: Claude only takes one picture per request, right? I've been making a separate call for each image and merging the answers myself.**

That isn't the case, and the merging step can go. Claude can accept several images in one prompt and reason over them together. In the Claude Messages API, put multiple `image` content blocks in the same `user` message, then follow them with a `text` block containing the question. The Claude Cookbook's vision notebook (published May 8, 2024, Python SDK, model `claude-opus-5-5`) does this with two images of a receipt in one example and four images of pants in another.

```python
import base64
from anthropic import Anthropic

client = Anthropic()

def image_block(image_path):
    with open(image_path, "rb") as image_file:
        data = base64.b64encode(image_file.read()).decode("utf-8")
    return {"type": "image", "source": {"type": "base64", "media_type": "image/png", "data": data}}

message_list = [
    {
        "role": "user",
        "content": [
            image_block("receipt1.png"),
            image_block("receipt2.png"),
            {"type": "text", "text": "Output the name of the restaurant and the total."},
        ],
    }
]
response = client.messages.create(model="claude-opus-5-5", max_tokens=2048, messages=message_list)
```